**Planning failure handling for a browsing agent beyond timeouts**

Slow pages are only one reason a browser action ends badly. Claude might request a URL scheme your application won't open, point at an element reference that is outdated or was never known, or call a member you disabled or haven't built. A call may also go unrun after a failure earlier in the turn. Sample texts include `Error: javascript_exec is not enabled in this environment.` and `Error: Navigation refused. Only http and https URLs are allowed.` In the Claude API's browser use tool (`browser_toolset_20260801`), all four situations are reported through `is_error: true` results.